**Team plan: Owners adding a connector versus members connecting it**

An Owner on Claude's Team plan who adds an MCP connector for the whole organization gets no prompt about signing in with a Claude account. That prompt goes to members instead: each sees it the first time they connect the connector on claude.ai or in Claude Desktop, and again on retrying a first sign-in they left incomplete. The prompt is the **How do you want to sign in?** dialog box, offered for connectors that have Claude as a sign-in option (beta).